Marisol manages engineering at a small logistics software company, and her director asked her to summarize in two lines how an AI vendor describes its value to programmers. She opened Anthropic's coding solutions page at claude.com/solutions/coding and found the framing at the top.

The page's headline is "Leading AI for developers." Beneath it, Anthropic describes Claude as "the not-so-secret advantage for world class engineering teams and software companies," and adds that teams can "Get complete insight into your codebase and accelerate exceptional software."

These are Anthropic's own marketing claims about Claude, so Marisol quoted them exactly and attributed them to Anthropic in her note. The wording also told her who the page addresses: developers, engineering teams and companies that build software.